**Signing off on one phase or the whole plan**

An approver of a phased modernization plan in the code-modernization plugin for Claude Code can sign off on just the first phase or on everything. The plan records who approved it, on what date, and which of the two scopes the approval covers, using these lines:

```
Approved by: ________________  Date: __________
Approval covers: Phase 1 only | Full plan
```

They form the Approval Block, section 8 of `MODERNIZATION_BRIEF.md`, which is generated by `/code-modernization:modernize-brief`.